**I heard a VC fund uses Claude Cowork for self-reviews. Doesn't that just mean people think less about their own performance?**

Airtree Partner Jackie Vullinghs reported the opposite. At Airtree, a venture capital firm backing founders in Australia and New Zealand, the Head of People built a detailed Claude Cowork prompt that draws on goals, metrics, one-on-ones and the performance framework stored in Notion. Vullinghs described the outcome this way: "we spend more time on reflection and better feedback conversations, not on the writing itself." In Vullinghs's account, the time taken out of drafting goes into reflecting on performance and into the feedback discussions around the review.